Two teams in Leila's agency used Claude heavily last month, yet the prepaid credit seemed to fall only when one of them was busy. As the budget analyst, she suspects that some usage is going unrecorded.

The likelier explanation is the seat tier. In Claude for Government, credit is held in a **billing account**, a funding pool with a dollar balance. Usage on self-managed seat tiers draws directly from that balance. Usage on Anthropic-managed seat tiers is covered by the seat price and is not drawn from the balance at all. If one of Leila's teams is on a self-managed tier and the other is on an Anthropic-managed tier, only the first team's activity reduces the available balance that tenant administrators see on the Billing page. Her forecast of credit use should count the self-managed usage alone.